**How to open a new matter with the privacy-legal matter-workspace skill**

These steps apply to the privacy-legal plugin in Anthropic's claude-for-legal repository, with matter workspaces enabled.

1. **Pick a slug.** A slug is the matter's folder name, written in lowercase with hyphens, such as `acme-msa-2026`, `zenith-renewal` or `vendor-xyz-nda`.

2. **Run the command.**

```
/privacy-legal:matter-workspace new zenith-renewal
```

The skill first has Claude check both `matters/<slug>/` and `matters/_archived/<slug>/`. If the slug already appears in either place, you are asked for a different one.

3. **Answer the intake interview.** It covers seven items:
   - the client
   - the counterparty, which may be more than one
   - the matter type: PIA (processing activity), DPA review, DSAR, regulator inquiry, transfer-mechanism review, incident or other, where PIA is a privacy impact assessment, DPA a data processing agreement and DSAR a data subject access request
   - the confidentiality level: standard, heightened or clean-team, with heightened prompting extra care in cross-matter settings
   - key facts, in 2–5 sentences
   - overrides to the practice playbook that are specific to this matter
   - slugs of related matters

4. **Review the files.** Claude writes `matter.md` from a template, holding the client, counterparty, matter type, key facts and overrides. It seeds `history.md`, the dated log of events, decisions, drafts and reviews, with one "Opened" entry. It also creates `notes.md` empty, ready for free-form working notes. The folder may optionally hold an `outputs/` subfolder for skill outputs on the matter.

5. **Decide whether to switch.** The skill tells Claude not to make the new matter active on its own. Claude asks instead whether you want to switch now, using `/privacy-legal:matter-workspace switch <slug>`.